Exhibitors at a trade show must complete a long booth-order PDF, and an events company has Claude fill its 50 fields from a spreadsheet row. Some finished forms come back with blanks where answers are mandatory, and others contain values that contradict each other.

These are known risks when an Agent Skill, meaning a set of instructions and scripts packaged for Claude, applies many form updates without validation. Claude might refer to fields that don't exist, produce conflicting values, skip required fields, or apply an update incorrectly.

The remedy is one extra file between analysis and editing. The Skill tells Claude to record every intended update in `changes.json`, then run a validation script on that file, and only afterward write to the PDF. This arrangement is the plan-validate-execute pattern, and its full sequence runs analyze, create plan file, validate plan, execute, verify.